Hassan, a platform administrator, is writing a troubleshooting checklist for colleagues whose AI tools fail to sign in to remote servers. He wants the checks listed in the order the traffic actually happens.

The example authorization discovery flow in the Model Context Protocol (MCP) specification, version 2026-07-28, gives him five stages:

1. The MCP client sends a request without a token, and the MCP server returns HTTP 401 Unauthorized.
2. The client gets protected resource metadata, which names the authorization server, from the MCP server.
3. The client gets authorization server metadata from the authorization server.
4. The OAuth 2.1 authorization flow runs, followed by a token request to the authorization server, which returns an access token.
5. The client sends MCP requests to the MCP server with that access token.

Stages 1, 2 and 5 involve the MCP server, while stages 3 and 4 involve the authorization server.